# Troubleshooting: A Scheduled Task Ran Late or Not at All

**Product:** Claude Desktop on third-party (3P), where a scheduled task is a prompt saved with a schedule on the **Scheduled** page of the Claude tab or the Code tab and run on the user's device in a new session each time.

**It started at 8:07 instead of 8:00.** This is expected, because recurring tasks begin up to ten minutes late. Turn on **Run at the exact time** for the task on the Claude tab's **Scheduled** page.

**History shows one Skipped entry and one run.** The device was asleep or the app was closed through several scheduled times. Once it wakes or opens, the task runs for the latest missed time only and groups the earlier ones under **Skipped**. A recurring task ignores any missed time more than seven days old, so such times don't appear in **History** at all.

**The run is waiting and a notification asks for sign-in.** In deployments where users sign in to a gateway, inference provider, or bootstrap server, an expired sign-in holds runs. They start after the user signs in again.

**The notification reads Reconnect or Couldn’t use, plus a connector's name.** That connector wasn't signed in. The run was not blocked; it continued without the connector. Sign in to the connector so that later runs can use it.

**History says the project was paused.** In version 20.3155.0 or later, a user can pause a project that has a project chat, and its scheduled tasks don't run until the project is resumed. Check one-time tasks after resuming: any that was due more than a day earlier is turned off and doesn't run.